Picture a coding agent on the Claude API that fetches long file listings and test logs over many turns. When its cost is estimated from the application's code, the reviewer wants to know how many turns a task goes through and whether those large tool results keep accumulating from one turn to the next. Usage reports do not expose such structural facts. The pair of questions, turn depth and tool-result buildup, forms the loop item of a code-based cost profile.